When a specific page element needs to be brought into view, the Claude Messages API browser toolset identifies it by an element reference like "ref_7". That reference is wrapped in a `BrowserRefTarget`, with `type` equal to "ref", and passed as the `target` of `scroll_to`. The `scroll` tool, by contrast, requires a coordinate target. The first object below suits `scroll_to`, and the second suits `scroll`.

```json
{ "type": "ref", "ref": "ref_7" }
```

```json
{ "type": "coordinate", "x": 300, "y": 200 }
```